Priya builds software for an online tutoring company. She has already settled what her Zoom integration should do, but she still has loose questions that cut across products: how the app models compare, which scopes matter, and whether to call the API or use MCP.

The Zoom plugin for Claude, a partner-built plugin in Anthropic's knowledge-work-plugins GitHub repository, has a skill for this stage. `zoom-general`, at `partner-built/zoom-plugin/skills/general/SKILL.md`, is a cross-product reference skill. It is meant for use after the workflow is clear, when someone needs shared platform guidance, app-model comparisons, authentication context, scopes, marketplace considerations or API-vs-MCP routing.

Order matters here. The skill calls itself background reference and says to prefer the workflow skills first. The plugin's workflows include `/start`, `/setup-zoom-oauth`, `/build-zoom-meeting-app`, `/build-zoom-bot` and `/debug-zoom`.